An advisor who gets no alternative-investment positions back needs to know whether the client really has none or the search went wrong. For that reason, an empty result is treated as an answer rather than a gap to fill: the brief states "no alts positions found for [client] in [platform]", lists what was searched, and contains no position table, real or sample. This is the instruction for handling a `NOTHING FOUND` platform read in alts-brief, one of the skills in Anthropic's Claude for Financial Advisors plugin.